**Questions and Answers: Capital IQ Deal Links in the Deal Flow Digest**

*What are the deal links?*
The funding-digest skill, in S&P Global's partner-built plugin within the anthropics/financial-services repository, creates a one-slide funding summary with a Top Deals table. The last column, Deal Link, gives each deal a clickable "View →" that leads to Capital IQ.

*Which address does a link open?*
It follows this pattern:

```
https://www.capitaliq.spglobal.com/web/client?#offering/capitalOfferingProfile?id=<transaction_id>
```

*Where does the ID come from?*
The placeholder `<transaction_id>` is replaced with the `transaction_id` value that the tool `get_rounds_of_funding_from_identifiers` returns for that round.

*How does pptxgenjs make a table cell clickable?*
The slide is built with pptxgenjs, which reads a link from the `options.hyperlink` property of the cell object. The skill's cell has `text: "View →"`, and its options hold the `hyperlink` object with a `url`, along with `color: "2B5797"`, `fontSize: 9` and `fontFace: "Arial"`.

*What is special about the color `2B5797`?*
It is the muted blue that the skill's "Monochrome Executive" palette assigns to Capital IQ deal links, and it is the only blue on the slide.

*What colors surround it?*
The rest of the base palette is black, white and gray. White `FFFFFF` forms the slide background. Near-black `1A1A1A` fills the header bar and sets the primary text. Labels, the footer and other secondary text take medium gray `6B6B6B`. Light gray `D0D0D0` draws borders and dividers, and off-white `F5F5F5` fills both the stat cards and alternating rows of the table.